**Q: Okay, I'm stuck. I'm creating a Claude Managed Agents agent on Amazon Bedrock and put `claude-sonnet-5-5` as the model. 400. Tried `anthropic.claude-sonnet-5-5`, 400 again. Should I paste in the inference profile's ARN?**

The ARN would fail too. Amazon Bedrock's beta Create Agent endpoint (`POST /anthropic/v1/agents`) refuses three forms of `model` with a 400 error:

- a Claude model name, such as `claude-sonnet-5-5`
- an ID with no geography prefix, such as `anthropic.claude-sonnet-5-5`
- an inference profile ARN

The accepted value is the inference profile ID, which starts with a prefix such as `us.`, `eu.` or `global.` that decides where the model runs. Send it as a string, or as `id` in an object:

```json
"model": "us.anthropic.claude-sonnet-5-5"
```